Developers looking for the least effort in bringing a Claude API integration from API version `2023-06-01` up to `2026-10-21` have a single command to reach for. Anthropic calls it the easiest way to upgrade your code:

```text
/claude-api api-version
```

One case falls outside the move: on Amazon Bedrock, `2026-10-21` works only with Claude 4.7 and later models, so Bedrock calls to older models keep their present version. Any integration that does upgrade should be tested against `2026-10-21` ahead of its release.